A restaurant franchise's head office dumps activity records from all of its brand organizations into one file and checks it in a single pass. Most rows fail, and the analyst blames unrelated activity types mixed into the dump.

Those rows are harmless: `axt-verify events FILE`, which verifies held events against the Access Transparency transparency log (beta), skips other activity types. The real cause is that any event whose `organization_uuid` differs from `--org` fails with exit status `1`. A parent organization's export covering several child organizations has to be split by organization first, and each part verified with its own `--org`, using the UUID from the Claude Console.

Exit status `1` also results when an event's leaf (log entry) cannot be rebuilt. Examples are a documented field that is not a string, a field name appearing twice, and a `type` that is missing or an unrecognized Access Transparency variant.